A game programmer adding video chat to a Windows tool has an empty source file and is unsure which headers belong at the top before writing any Zoom code.

The C++ quick start in the Zoom plugin's `video-sdk/windows` skill begins a Zoom Video SDK for Windows program with four includes and one macro:

```cpp
#include <windows.h>
#include "zoom_video_sdk_api.h"
#include "zoom_video_sdk_interface.h"
#include "zoom_video_sdk_delegate_interface.h"

USING_ZOOM_VIDEO_SDK_NAMESPACE
```

The first line is the Windows header, and the other three are the SDK's own: `zoom_video_sdk_api.h`, `zoom_video_sdk_interface.h` and `zoom_video_sdk_delegate_interface.h`. After the includes comes the `USING_ZOOM_VIDEO_SDK_NAMESPACE` macro, written on its own line without a semicolon. With this opening in place, the quick start goes on to create the SDK object with `CreateZoomVideoSDKObj()`, initialize it, add a listener, join a session and process Windows messages.